An organization whose people are already arranged in identity provider groups and roles can have Claude connectors inherit identity from those existing groups and roles. The identity provider handles signing each user in to the connector, provided that single sign-on (SSO) is turned on for Claude and also for the connector. This generally available option of Enterprise-managed auth, for Team and Enterprise plans, is called IdP-managed auth.